**Q: I run our observability stack and collect Claude Code's OpenTelemetry logs. I need to tie events to individual messages, see where a tool came from, and deal with content getting cut off. What's available?**

Claude Code 2.1.214 added three attributes to OpenTelemetry log events: `message.uuid`, `client_request_id` and `tool_source`. Their stated purpose is message-level correlation and tool provenance, that is, connecting events at the level of a message and recording a tool's origin.

The cut-off you see may be the 60 KB truncation limit on OpenTelemetry content attributes. The same release added the environment variable `CLAUDE_CODE_OTEL_CONTENT_MAX_LENGTH`, which configures that limit.